**Missing MCP servers and lost settings on network file systems**

A Claude Code session on a network file system could start without the user's trusted folders and MCP servers when the configuration file was wrongly reported as missing. Version 2.1.318 made such sessions check again, which reduces how often this happens. On shared network home directories, that version also cut down on saves that delete, briefly empty, or overwrite files with an older or near-empty copy. The files concerned are the stored login, settings files and `~/.claude.json`.